A student building her first iOS project wants club members to enter a Zoom meeting by tapping one button. She has the pieces written but is unsure which has to happen first.

The Zoom plugin for Claude answers this in its Meeting SDK iOS preflight runbook, which asks developers to confirm a lifecycle order of four steps:

1. Initialize the SDK and register event handlers.
2. Authenticate the SDK session/token.
3. Join or start the meeting or webinar with role-appropriate credentials.
4. Handle in-meeting events and network/media state updates.

Two details matter for her button. Event handlers are registered at the very beginning, together with initialization, and authentication comes before any join or start. She can read through her code and check that its calls run in that sequence.